**Q: For my chat-app MCP server, I figured "how many members are in this channel?" is a bad eval question because the number moves. Correct?**

Correct, and it is one of the examples given in the MCP Server Evaluation Guide in Anthropic's mcp-builder skill. The guide requires questions designed so that the answer does not change over time, which rules out anything that relies on dynamic "current state". It lists three things not to count: the number of reactions to a post, the number of replies to a thread, and the number of members in a channel. The guide's term for the property it wants in answers is stable.